Fable was made available at Carvana to select power users beyond engineering, according to Anthropic's case study of the online car retailer. One of them, a senior attorney, used Fable to work across large transaction document sets, with consistency maintained even deep into lengthy reviews. The attorney particularly valued Fable's ability to distinguish facts from estimates and to identify gaps in the material rather than fill them with plausible answers. In the attorney's words, "a confident wrong answer is far worse than no answer."